**Putting a $20 cap on sessions a deployment starts**

To hold each session started by a deployment to $20 of list cost (usage priced at public list rates), express the figure in US cents as the string `"2000"`. Include it in the deployment's create request or in a later update:

```json
{"budget": {"type": "limit", "max_list_cost": {"amount": "2000", "currency": "USD"}}}
```

No deployment-specific format is needed. Claude Managed Agents (beta) uses the same `budget` object for deployments as for individual sessions.